`workflow_dispatch` and `repository_dispatch` are two GitHub event types that the Claude Code GitHub Action roadmap planned to support on the path to `v1.0`. The roadmap entry gave its purpose as follows: "Dispatch Claude on events triggered via API from other workflows or from other services". The item appears without strikethrough in ROADMAP.md of the anthropics/claude-code-action repository, which was written during the action's beta.